After a merger, a drone-parts retailer is deciding where to run its spec-sheet assistant, which has Claude read product pages and PDFs from links. The developer must report which destinations keep that ability.

The feature is the web fetch tool. It is available, with and without dynamic filtering (code that Claude writes and runs to trim fetched content), on four platforms:

- Claude API
- Claude Platform on AWS
- Claude Models on Google Cloud (Anthropic managed)
- Microsoft Foundry

Foundry needs a closer look. Deployments hosted on Azure support only `web_fetch_20250910`, with no dynamic filtering, response inclusion or cache bypass, while deployments hosted on Anthropic support all versions.

The model can narrow the choice further. For Claude Mythos Preview, web fetch is available on the Claude API and Microsoft Foundry, so an assistant built on that model has those two destinations.